**People > Tiers** is the page in Claude for Government where an administrator sees or changes seat tiers once setup is finished. Seat tiers are what set each person's spend limits. The page lives in the org view, so getting there takes two moves: select **Switch to org view** in the page footer, then go to **People > Tiers**.